An executor model that cannot be forced to seek advice can still be asked to, though it may decline. This comes up with the advisor tool (beta, Claude API) whenever setting `tool_choice` to the advisor would return a 400 error. Because a prompt offers no guarantee, track the share of conversations in which the executor actually calls the advisor model. If the executor is an Opus model, use prompting written for Opus executors. For any other executor, add a brief user message reminding it to consult the advisor, known as the mid-conversation nudge.